# External Storage and its activation in the Claude API

External Storage, in the Claude API, is a storage bucket that lives in the organization's own cloud account. Anthropic writes inference data to that bucket from each Workspace the storage is attached to.

Storage that is still pending is verified and made available by a beta method named Activate External Storage:

**POST** `/v1/organizations/external_storage/{external_storage_id}/activate`

Verification happens only for pending storage. If the storage is already available, active or draining, the method runs no check and hands the storage back unchanged.

A successful call returns a `BetaExternalStorage` object. This is the example 200 response for an AWS bucket:

```json
{
  "id": "estrg_01SDCCSbTxrXDpWc1phhtcfK",
  "created_at": "2024-10-30T23:58:27.427722Z",
  "display_name": "display_name",
  "provider_config": {
    "account_id": "111122223333",
    "bucket_name": "acme-safety-retention",
    "region": "us-east-1",
    "type": "aws"
  },
  "setup_template_version": "2",
  "status": {
    "type": "pending_configuration"
  },
  "type": "external_storage",
  "updated_at": "2024-10-30T23:58:27.427722Z",
  "user_profile_id": "uprof_01SDCCSbTxrXDpWc1phhtcfK"
}
```

Nine fields appear at the top level: `id`, `created_at`, `display_name`, `provider_config`, `setup_template_version`, `status`, `type`, `updated_at` and `user_profile_id`. The top-level `type` is `"external_storage"`.

Two of the nine are nested objects, and each carries a `type` of its own. Inside `provider_config`, the AWS example lists `account_id`, `bucket_name`, `region` and `type: "aws"`. Inside `status`, the `type` field is shown as `"pending_configuration"`. Code that wants the status value therefore reads `status.type`, since `status` in this response is an object and not a plain string.